Before a Claude for Government user can send messages to Claude, they need a seat tier. One route to it is an organization owner, who manages the organization's seats and can hand one out. An owner's manual action is not the only route, because Claude for Government also supports automatic seat assignment. The tier a user holds shows up in the Seat tier field of the Account tab.